**Streaming behavior of the `fallback` block**

The `fallback` content block (`BetaFallbackBlock`), which marks where one model's output gives way to a fallback model's output, is handled like a server-tool content block when a beta Messages API response is streamed. It arrives through the standard pair of events, `content_block_start` followed by `content_block_stop`. The block carries no deltas, so a stream handler for `POST /v1/messages` has no incremental pieces to accumulate for it.